**Same symptom in two orgs I support: neither can add a repository to a Claude Tag Bundle, but one gets 403 and the other 503. Why the different statuses?**

Two separate organization-level conditions can block that operation in the Claude Tag API (beta, Claude Enterprise organizations only).

If the `403` carries `remote_sessions_not_enabled`, that organization isn't enabled to run Claude's sessions in the cloud. It can't add repositories or plugins, and it can't add or update credentials or domain entries.

The `503`, if it never clears, may mean the other organization stores data outside the US. Such an organization gets `503` on those same operations every time, so stop retrying.

Both cases go to the Anthropic account team. Ask what the first organization can change, and whether the second stores data outside the US.